A partner at a boutique firm wants to think through the firm's general approach to enforcement letters and does not want any one client's facts shaping the discussion. The ip-legal plugin from Anthropic's claude-for-legal repository lets her step out of every client file:

```
/ip-legal:matter-workspace none
```

The plugin tracks the current engagement on a single line, `Active matter:`, in the practice-level CLAUDE.md, the file that holds the practice profile. Running `none` sets that line to `none — practice-level context only` and confirms the change with her. From then on she works at practice level, detached from any matter. This differs from closing a matter: `none` changes only the pointer, and the matter's folder stays where it was.